**Reading a telemetry destination's trace settings in Terraform**

Four values describe how a telemetry destination handles traces: whether it receives them, what the exported spans contain, which URL they are posted to, and how many bytes of content one span can carry. The Anthropic Terraform provider reports these as the Boolean `enabled`, the String `content_mode`, the String `endpoint_url` and the Number `max_content_bytes`. All four are read-only, and they sit together in `items.traces`, a block on each item of the `anthropic_telemetry_destinations` data source.

```
items.traces = { content_mode, enabled, endpoint_url, max_content_bytes }
```